Claude Cowork is a generalist out of the box, and plugins are what turn it into a specialist for a given function. A plugin bundles three things. Skills are encoded workflows that tell Claude how a team does something, subagents are autonomous workflows that Claude runs end to end, and connectors are two-way integrations with the systems a team already uses.